**Which events can a client still send once a Claude Managed Agents session has spent its whole budget?**

Only four, and all of them settle work that is already in progress: `user.tool_confirmation`, `user.tool_result`, `user.custom_tool_result` and `user.interrupt`. The restriction holds for as long as the session is at or over its budget, the optional hard spend ceiling set when the session is created.

Anything that would start new work gets a 400 error. `user.message` is one such event, and the error names the list of accepted events, so the response itself tells you what is allowed. To get past the restriction, change or remove the budget with a session update. Session budgets are part of Managed Agents, which is in beta under the `managed-agents-2026-04-01` header.